The IT manager at a research institute owns its Claude Enterprise organization. Several principal investigators have asked for a shared tool that helps their teams pick and refine research questions, and he wants to know whether anything must be switched on first.

The tool is the Scientific Problem Selection skill, a workflow that guides scientists from ideation through project execution. Before uploading it for a Team or Enterprise organization in Claude.ai, an Organization Owner checks two settings. He opens Organization settings, searches for "Skills", and clicks the first result. There he makes sure that the switch for skills and the switch for code execution are both turned on. With both confirmed, he can open the organization's skills and plugins, select the add button at the top, and upload the scientific-problem-selection zip file he downloaded.